**My `tool_used: Skill` grader has a "plugin-fired indicator" badge in the eval report. I assumed every grader feeds the score, so is something broken?**

Nothing is broken, but the assumption is wrong. Some graders in a Claude Code plugin eval suite don't count toward the score, and `tool_used: Skill` is one example. A grader is a pass/fail check on what Claude produced in a run, and the HTML report from `claude plugin eval` lists each run's graders. Those that don't count toward the score carry the `plugin-fired indicator` badge, which tells them apart from the scoring ones. When you're working out why a run got its score, look at the graders without that badge.